**Someone on our security team says EFS is incompatible with every other Anthropic program, so we'd have to leave them all first. True?**

That overstates it. Enterprise Frontier Safeguards (EFS), in beta on Claude Platform on AWS, can't be combined with *some* Anthropic access programs, which isn't the same as all of them. The Cyber Verification Program is one that you can keep alongside EFS.

For any other program, don't guess in either direction. Gather the programs that your organizations use, across all of them and not only the one planned for EFS, and tell your Anthropic account team or Anthropic support.